**Q: I'm pretty new to analytics, and a teammate of mine uses a screen reader. I've started making charts with Claude through Anthropic's Data Analyst plugin, but a chart is just a picture, so what is Claude told to do for people like her?**

The plugin's data-visualization skill gives Claude three instructions for screen readers. First, include alt text, the written description attached to an image, and have it describe the chart's key finding. Second, provide a data table alternative alongside the visualization, so the numbers are available in another form. Third, use semantic titles and labels.

For a monthly revenue chart, that would mean alt text stating the main result, with a table of the monthly figures placed next to the chart.